For sign-up from your connector, Anthropic support handles the case in which the Claude Console can't take a connector submission because of a data setting on your Console organization. HIPAA readiness is one such setting, and zero data retention and a customer-managed encryption key are two others. Sign-up from your connector is the beta feature that adds a dialog box in Claude offering **Continue with Claude** to people who add your connector. That dialog box stays off for your listing until you ask Anthropic to turn it on.